Not every extracted entry says whether something is present, when it applies or whom it concerns. That information is added only when the schema marks a field `finding: true`, and even then an axis is set only if the clinical note moves it off its default. The axes are named `presence`, `temporality` and `experiencer`, and the guidance for assigning them is in `references/assertion-classes.md` of the clinical-note-extract skill, part of Anthropic's anthropics/healthcare GitHub repository.